**A starting point for a HIPAA-ready Cowork device policy**

Deciding what an environment needs, and verifying that the deployed configuration meets those needs, is the organization's own responsibility when it prepares computers for Cowork (local mode) under the Claude Enterprise HIPAA configuration. As a recommended place to begin, an administrator can put the organization ID in `forceLoginOrgUUID`, write `false` for both `isLocalDevMcpEnabled` and `isDesktopExtensionEnabled`, and write `[]` for `otlpContentCapture`. Those four keys make up Anthropic's sample Claude Desktop policy, which a device management tool installs on members' macOS and Windows computers.